Martin Emde's team at Gusto analyzed its Claude Code session transcripts and found that roughly 10% of those since mid-May 2026 included an auto mode denial, meaning the auto mode classifier had blocked an action it judged potentially harmful. The analysis was the team's own. Anthropic's article "Running auto mode in production," dated August 7, 2026, presents the figure as evidence that the classifier is doing real work without dragging on legitimate tasks.